# Questions and answers: starting and ending an MCP event subscription

These answers describe the non-normative SDK guidance of SEP-3415 (MCP Events Extension, created 2026-10-05), with code from its example Python SDK.

**Can event names be hard-coded in the client?**
The guidance treats names and arguments as unknown at code time. They are discovered while the program runs, through `events/list`, usually with the LLM choosing what to watch. For that reason the client SDK exposes subscriptions as a dynamic API.

**What does a subscription look like in code?**
`sub = await client.subscribe(name="email.received", arguments={"from": "*@anthropic.com", "redact_pii": True})` starts one, `async for event in sub:` reads from it in any delivery mode (poll, push or webhook), and `await sub.cancel()` ends it.

**What enables webhook delivery on the client?**
An optional setting that applies to the whole client: `MCPClient(server_url="...", webhook=WebhookConfig(url="https://proxy.example.com/hooks/client123"))`. Unless `secret_provider=...` supplies a secret, the SDK creates a `whsec_` secret per subscription.

**What if the server is at its subscription limit?**
It reports `ResourceExhausted`. Servers SHOULD apply that limit before running `on_subscribe`, the server hook that sets up an upstream listener, so a refused subscription provisions nothing upstream.

**How does the server learn that a subscription ended?**
The teardown hook `on_unsubscribe` has an explicit trigger in two modes. For push, the trigger is the stream closing. For webhook, it is a call to `events/unsubscribe` or a lapsed TTL. Poll sends no ending signal, because the client merely stops calling `events/poll`, so the SDK relies on an expiring lease instead.